**I installed my own Claude Code mod as a plugin, and now I keep editing its source files, but nothing changes. I assumed Claude Code always reads from my project folder?**

It doesn't always. If your plugin was copied at install, Claude Code runs that installed copy, so edits in your working folder never reach the code that's running. While you develop, point `--plugin-dir` at your working copy instead:

```bash
claude --plugin-dir ./first-mod
```

An interactive Claude Code session started with `--plugin-dir` hot-reloads the plugin directory. It also reports problems such as a load error or a skipped hook as a dim line in the transcript, whereas a session running a mod installed from a marketplace writes that line to the debug log.